Can an existing Claude agent keep all of its building blocks after a move to Amazon Bedrock's `InvokeModel` or `Converse` APIs? That depends on which blocks it uses. The endpoint serving those APIs, `bedrock-runtime`, supports tool use, yet four agent-oriented features are absent from it. An agent loses access to programmatic tool calling, Agent Skills and the MCP connector there, and it can't run on Claude Managed Agents through that endpoint either.